`format_document` is the Python function that implements the "format" prompt in the example MCP (Model Context Protocol) server of the Claude Academy course on Claude with Google Cloud's Vertex AI. The server code uses `@mcp.prompt` to give the prompt its name, "format". The prompt's job is rewriting a document in Markdown, and its `doc_id` argument identifies the document.